**`append` and `Append` on the thread helper**

`append` belongs to the Claude SDK helper for message threads, a beta feature (header `message-threads-2026-08-12`) in which the server keeps the conversation for a short time. The method puts messages on the thread, and no request is sent when you call it. Its spelling depends on the SDK:

```
thread.append(...)      # default form, as in Python
thread.Append(...)      # C#, Go
$thread->append(...)    # PHP
```